After a plugin's last installation is removed, Claude Code usually deletes its saved data, yet some can remain: you kept it, another plugin uses the same folder, or the list of installed plugins couldn't be read back. For the cases you didn't choose, Claude Code v2.1.281 or later is needed to see this reported. Inside a session, the report is the text `· data preserved`, shown when `/plugin` asked about the data. From the shell, `claude plugin uninstall --json` reports `keptData: true`.